The owner of a photo archive tagging service notices runtime piling up on a session whose agent halted before lunch. She had assumed that a halted turn shuts everything down.

With async tools in Claude Managed Agents (beta), the agent does its work through scripts, and most stops leave those scripts open. A stop is something like a refusal, a billing error, or the tool use limit cutting the turn short. The open scripts continue without any time limit. While they work, the thread's status remains `running`, and that is why runtime keeps accruing.

If the tagging should end along with the turn, the service has to interrupt the agent, which ends the scripts and closes their open calls. At the session budget, the server ends some scripts itself.